Amazon Bedrock supports interleaved thinking, where Claude reasons about a tool result before acting again, through the Messages API. Models with available status:

- Claude Fable 5.1 and Fable 5
- Claude Mythos 5.1 and Mythos 5
- Claude Opus 5.5, Opus 5, Opus 4.8 and Opus 4.7
- Claude Sonnet 5.5 and Sonnet 5
- Claude Haiku 5.5

Claude Haiku 4.5 is the one beta entry, and it interleaves only with the deprecated extended thinking. Amazon Bedrock (bedrock-runtime) is a separate platform entry with its own model list.